`DlpWebhookTransportError` is the Claude Enterprise Inference hooks error for a connection to your AI security server that failed or dropped before a complete answer arrived. Examples include a hostname that didn't resolve or resolved to a private address, a refused or reset connection, and a failed TLS handshake. A network problem on Anthropic's side can surface the same way. This error doesn't count toward the circuit breaker, the mechanism that stops enforcement after sustained failures.